For a client interview, a law clinic student using Anthropic's legal-clinic plugin (anthropics/claude-for-legal) can get a formatted case summary that includes spotted issues, conflict flags and triage; the command is `/client-intake`. When the need is a first draft of a common document, the plugin populates a practice-area template using the case notes. That draft is only a starting point and is not to be treated as final, and the command that produces it is `/draft [doc type]`.